A wedding-photography studio's client assistant should be able to search the studio calendar but never wipe it. The developer has frozen a copy of the calendar server's tools and wonders whether the on/off switches still work on that copy.

They do. In the MCP connector (beta) on the Claude Messages API, an `mcp_toolset` configures one Model Context Protocol server's tools. With `mcp-client-2026-09-15` or `mcp-client-2026-11-21`, it can hold a pinned `tools` array. The toolset then consists of exactly those entries, with `default_config` (settings for all tools) and `configs` (per-tool overrides) applied on top. In this Python dictionary, `saved_tools` is the frozen copy:

```python
toolset = {
    "type": "mcp_toolset",
    "mcp_server_name": "google-calendar-mcp",
    "tools": saved_tools,
    "configs": {"delete_all_events": {"enabled": False}},
}
```

Since the API doesn't ask this server for its tools, the response carries no `mcp_tool_listing` block for it, and code shouldn't wait for one.